**How to use Claude Code from CI and scripts: changes in 2.1.119 and 2.1.120**

Several changes in these two releases of Claude Code concern non-interactive runs and pull-request work.

1. **Run the review as a subcommand.** Version 2.1.120 added `claude ultrareview [target]`, which runs `/ultrareview` non-interactively from CI or a script. Findings are printed to stdout, and `--json` switches to raw output.

```bash
claude ultrareview --json
```

2. **Read the exit code correctly.** The command exits 0 on completion and 1 on failure. The findings themselves arrive on stdout, so that is where a script looks for them.

3. **Rely on agent tool lists in print mode.** From 2.1.119, `--print` mode honors the `tools:` and `disallowedTools:` fields in an agent's frontmatter, as interactive mode does. That release also made `--agent <name>` honor the `permissionMode` in the agent definition for built-in agents.

4. **Pass pull-request URLs from other hosts.** The `--from-pr` flag was widened in 2.1.119 to accept GitLab merge-request, Bitbucket pull-request and GitHub Enterprise PR URLs. In output, shorthand links of the form `owner/repo#N` use the host of your git remote, where earlier they always pointed at github.com.

5. **Expect an extra variable in subprocesses.** As of 2.1.120, Claude Code sets the `AI_AGENT` environment variable for the subprocesses it starts. Its purpose is to let the `gh` CLI attribute traffic to Claude Code.